The head of security at a retail chain has a board meeting tomorrow. Her company runs Okta, CrowdStrike and Splunk, and she expects to be asked whether those products can take in information about employees' use of Claude.

All three appear in Anthropic's list of providers with integrations built on the Claude Compliance API, published in its announcement dated May 21, 2026. That API gives security and compliance teams programmatic access to conversation content from Claude Enterprise and to activity events from Claude Enterprise and the Claude Platform. Other listed providers include Check Point, Cloudflare, Datadog, Fortinet, IBM Guardium, Microsoft Purview, Netskope, Palo Alto Networks, Proofpoint, SentinelOne, Wiz and Zscaler. These names are part of a group of over 100 providers, and the full list is in Anthropic's Help Center.